**Can I fire off three outcomes at once in a single Managed Agents session and let them run side by side?**

No. A Claude Managed Agents (beta) session handles one outcome at a time, where an outcome is a task and rubric sent as a `user.define_outcome` event. To run several, chain them: send the first, wait for its terminal `span.outcome_evaluation_end` event, and only then send the next `user.define_outcome`.

The terminal `result` values are `satisfied`, `max_iterations_reached`, `failed` and `interrupted`. A `needs_revision` result is not on that list, since the agent starts another iteration of the same outcome. Packing them into session creation doesn't work either: more than one `user.define_outcome` in `initial_events` rejects the whole create with a 400.